# Worked example: rewriting prompts for a long-running Claude Fable 5 assistant

A developer has used Claude Fable 5 over many sessions on several workstreams. The latest request was bare: "Update the import script." After many tool calls, the closing message read:

```text
parser → dedupe pass → fails on path B; fixed per earlier hunch
```

**Diagnosis.** In extended or agentic conversations, Claude Fable 5 can drift into arrow-chain shorthand, heavy implementation detail, overly technical wording and references to thinking the user never saw. Here "path B" is a label the model made up, and the "hunch" was never shown.

**Rewrite 1: add intent.** The developer fills in the template "I'm working on [the larger task] for [who it's for]. They need [what the output enables]. With that in mind: [request]."

```text
I'm working on the catalog import for the sales team. They need a product list without duplicates. With that in mind: update the import script.
```

Claude Fable 5 tends to do better with the reason stated, as it can connect the job to relevant information instead of inferring intent.

**Rewrite 2: add a communication-style addendum.** This prompt block permits shorthand between tool calls and treats the final summary as a re-grounding for someone who saw none of the work. It leads with the outcome, followed by what is needed from the user and supporting detail. Sentences are complete, terms are spelled out, and each identifier gets its own plain-language clause. Arrow chains, hyphen-stacked compounds and invented labels are excluded, and clarity wins over brevity.

**Rewrite 3: capture past lessons.** To start a memory system from the existing history, the developer asks the model to reflect on previous sessions, have subagents (delegated helper agents) identify core themes and lessons, store them in a named location, and consult that location in future.